**Timeline: Hooks Across a Claude Code Session**

Hooks are automation scripts tied to Claude Code events. The hook-development skill of the plugin-dev plugin, in anthropics/claude-plugins-official, summarizes nine events, arranged here by the moment at which each fires.

**Startup.** Claude Code validates hooks as it starts. The skill reports three outcomes: a loading failure if hooks.json contains invalid JSON, warnings if scripts are missing, and syntax error reports in debug mode. Once the session is running, `/hooks` lists what was loaded.

**The session begins.** SessionStart fires, and its use is loading context.

**The user enters input.** UserPromptSubmit fires, for adding context and for validation.

**A tool is used.** PreToolUse comes before the tool and serves validation and modification. PostToolUse comes after it and serves feedback and logging.

**Other moments during the work.** Notification fires when the user is notified and suits logging and reactions. PreCompact fires before context compaction so that context can be preserved. SubagentStop fires when a subagent is done and is used for task validation.

**The agent stops.** Stop provides a completeness check.

**The session ends.** SessionEnd handles cleanup and logging.

A developer who wants to observe hooks at work can start Claude Code in debug mode:

```bash
claude --debug
```

Debug mode, according to the skill, shows the registration of hooks, logs of their execution, the JSON that goes in and comes out, and timing information.